Kwame, a consultant scripting an inventory for a client, gets the first batch of a workspace's service accounts and tries `page=2` for the rest, as he would on many other APIs.

The Claude API's beta List Service Account Workspace Members endpoint paginates with a cursor rather than page numbers. Each response carries `next_page`, an opaque cursor, meaning a string to pass back unchanged. Kwame sends it as the optional `page` query parameter of the following request:

```bash
curl "https://api.anthropic.com/v1/organizations/workspaces/$WORKSPACE_ID/service_accounts?page=$NEXT_PAGE" \
    -H 'anthropic-version: 2026-10-21' \
    -H "Authorization: Bearer $ANTHROPIC_API_KEY"
```

Here `$NEXT_PAGE` holds the previous response's `next_page`. He repeats this until `next_page` is null, which signals that no more results exist. The bearer token is an OAuth access token with the `org:admin` scope; Admin API keys are not accepted.